**Q: We deploy through MCP, one server each for dev, staging and production, and each has a `release` tool. How do I make Claude Code run a check before any of them fires?**

Register a `PreToolUse` hook, a script that runs before the tool call, in the project's `.claude/settings.json`:

```json
{
  "hooks": {
    "PreToolUse": [
      {
        "matcher": "^mcp__.*__release$",
        "hooks": [
          { "type": "command",
            "command": "${CLAUDE_PROJECT_DIR}/.claude/hooks/release-gate.sh",
            "args": [],
            "onFailure": "block" }
        ]
      }
    ]
  }
}
```

The matcher catches `release` on every MCP server, so one entry covers all three environments. Save the gate as `.claude/hooks/release-gate.sh` and make it executable with `chmod +x`. `onFailure` needs Claude Code 2.1.295 or later and blocks the release if the script can't start or times out. On Windows outside WSL, a bash gate script can't start, so every release is blocked.